Reading, changing and archiving one existing agent each have their own call in the beta Claude Managed Agents API for Amazon Bedrock. Retrieval is the only one of the three that uses `GET`. Updating and archiving both use `POST`, and archiving has its own sub-path ending in `/archive`. The operations are named Get Agent, Update Agent and Archive Agent.

```
# Get Agent
GET /anthropic/v1/agents/{agent_id}

# Update Agent
POST /anthropic/v1/agents/{agent_id}

# Archive Agent
POST /anthropic/v1/agents/{agent_id}/archive
```